# Worked Example: Rolling a Policy Change Through a Coordinator

A support team runs Claude Managed Agents, in beta on Amazon Bedrock, with the `coordinator` multiagent type. The coordinator lists three agents: one for triage, one for ticket lookup, and one for drafting replies. The team has just updated the lookup agent so that its toolset uses the permission policy `{"type": "always_ask"}`, under which every call waits for a person's approval.

**First observation.** A new coordinator session starts, and the lookup agent acts under its former policy. This is expected. The change reaches a coordinator's new sessions only after the coordinator itself is updated to name the agent's new version.

**Building the coordinator update.** An engineer drafts a request that lists only the lookup agent. That draft is wrong, because an update replaces the coordinator's list of agents. All three have to be in the request. The second draft includes all three but leaves `version` off the triage and drafting entries. That also changes behavior, since an entry without a version moves to the latest version of its agent. The final request looks like this in outline:

| Agent entry | What the update sends |
| --- | --- |
| Triage | The `version` it already had |
| Ticket lookup | The new version |
| Reply drafting | The `version` it already had |

In the C# and Go SDKs, the field is spelled `Version`.

**Sessions already open.** Two coordinator sessions were started before the change, and so was one session of the lookup agent alone. Updates don't reach existing sessions, so the team archives all three and starts new ones.